**Q: Adding a "keep answers short" instruction to my Claude prompt can only save money, can't it?**

A: Not necessarily, because the instruction is input that gets sent with each request. In an eval hill-climb where cost is the goal and the candidate change is prompt text, price the instruction first:

per-request input tokens × requests per case

Compare that with the saving you predict. Suppose the new text is 250 tokens and each case makes 8 requests. That adds 2,000 input tokens per case. If the predicted saving is worth less than those tokens cost, the candidate is disqualified on paper and no round needs to be spent on it. Ideas that survive the arithmetic can go on to be tested.